# Troubleshooting: A 400 Error from Claude Opus 5 in Code That Sends `budget_tokens`

**What you see.** Requests to Claude Opus 5 on the Claude API come back with a 400 status, and your request code includes `budget_tokens`.

**Cause.** Claude Opus 5 returns a 400 for `budget_tokens`, so code that sends it cannot run against that model.

**Find it, along with related leftovers.** Open Claude Code in the project and run:

```text
/claude-api prompt-audit
```

This calls `prompt-audit`, a command in the Claude API skill bundled with Claude Code. It inspects request code as well as prompts and flags whatever was written for some other model. Fixes arrive as a proposed diff, together with a list of what the command chose not to touch, so your job is to review a patch.

In Anthropic's support-desk example, the command produced 10 findings and put `budget_tokens` (at `support_agent.py:10`) first. It called that finding an outage and classed everything else as quality.

**Keep going after the error clears.** Stale text that raises no error is still expensive, in one of two ways:

- Instructions that the newer model takes too literally increase the bill.
- Text that no longer suits the model lowers accuracy. On Anthropic's support-desk evaluation, Claude Opus 5 regained accuracy from each of three removals: a retired thinking setting, rules that contradicted each other, and a hand-rolled scratchpad that conflicted with the model's own thinking.

**Prevent a repeat.** Every Claude generation reacts to prompts in its own way, so wording aimed at models you have left behind builds up over time. Audit against the model you run today and again at every model change. Include tool descriptions and skills, where the same patterns tend to appear. The audit lowers spend without giving up quality.